**Capturing both a score and the conditions behind it**

Later rounds of tuning need a reference score and a record of the setup that produced it. So before the loop starts, the Claude-powered app is left untouched and run on every eval case, with as many repetitions per prompt as were chosen. The model id, disabled tools, local patches or stubs, lockfile hash and repo commit are noted as an environment fingerprint. This run is the hill-climbing baseline, and it goes into both `_state.json` and `baseline/`.